A commercial lease came back from the landlord's attorney covered in insertions and deletions. The tenant's lawyer, working alone in a small practice, wanted help responding to all of it, but he needed any help to show up visibly in the document so he could see exactly what had been altered.

Claude for Word handles this kind of job. A user can ask it to work through a counterparty's markup, meaning the edits the other party has made to the draft. When the work happens in tracked changes mode, where Word records edits visibly instead of applying them silently, every edit Claude makes is returned as a tracked change. The lawyer would open the lease, ask Claude for Word to go through the landlord's markup with tracked changes mode on, and receive Claude's edits as tracked changes. Anthropic announced this capability on December 16, 2026.